**Q: I'm a department head, and a colleague said Claude Academy's Teaching AI Fluency course is only for professors who lecture. Is that right? What would I get from it?**

Your colleague has the audience too narrow. Teaching AI Fluency is aimed at faculty, instructional designers and educational leaders. Participants learn to apply the 4D Framework (Delegation, Description, Discernment and Diligence) to their own educational practice and to use AI as a thinking partner. The course points that partnership at three jobs: enhancing course design, creating coherent learning materials, and developing authentic assessments. While doing this work, participants also model responsible AI collaboration for their students.